**A find-and-replace that would break Admin API requests**

Renaming every occurrence of an old Admin API field across a codebase catches more than it should. Claude API version `2026-10-21` changed what responses contain, swapping in `group.type` on rate limits and `scope` on API keys, but it left two inputs as they were. Code that narrows a rate-limit listing keeps passing the `group_type` query parameter, and code that narrows an API key listing keeps passing the `workspace_id` filter.